**Prompt review: an invoice assistant that tries to switch Claude's thinking down**

*Submitted change.* The assistant runs on the Claude API with adaptive thinking, where Claude decides for each request whether to think. To cut latency, the author added a system prompt line asking for direct answers and told the model to return invoice totals as a bare number.

*Comment 1: order of controls.* Effort is the main control over how often and how deeply Claude thinks, so choose the level first. Prompt guidance is for when Claude still thinks too much or too little at that level.

*Comment 2: wording.* A system prompt line applies to every turn. For less thinking, use:

```text
Thinking adds latency and should only be used when it will meaningfully improve answer quality, typically for problems that require multistep reasoning. When in doubt, respond directly.
```

The opposite line, for more thinking, is "This task involves multistep reasoning. Think carefully before responding."

*Comment 3: scope.* If only some turns need steering, end that user message with `Answer directly without deliberating.` or `Please think hard before responding.` The cached prompt then stays as it is.

*Comment 4: bare totals on Claude Opus 5.6.* Asked for only a number at `low` or `medium` effort, Claude Opus 5.6 occasionally skips steps and miscalculates. Have it work out the calculation to prevent this.

*Comment 5: Claude Sonnet 5.6.* If this prompt also runs on Claude Sonnet 5.6, asking for a direct answer can cause mistakes in multistep calculations, and invoice totals are often multistep. Reduce that model's thinking by starting the conversation with the system prompt text from its prompting guide.